**`managedMcpServers` and precedence**

`managedMcpServers` is a Claude Code managed setting through which an organization provides Model Context Protocol (MCP) servers. A server supplied this way ranks above local-scoped, project-scoped and user-scoped servers, plugin-provided servers and claude.ai connectors. When any of those duplicates it, Claude Code connects the organization's definition. The behavior requires Claude Code v2.1.259 or later.